The README of `litigation-legal`, the Litigation Counsel Plugin in Anthropic's claude-for-legal repository, advises: "Connect a research tool first — the citation guardrails depend on it." Without one, every cite is tagged `[verify]`, and the reviewer note above each deliverable records that sources weren't verified. The plugin works either way. It does more of the verification for the user when a research tool is connected.